A contributor to an open-source database connector finds one part of the Model Context Protocol (MCP) specification awkward and wants to argue that it should be retired. She wonders whether disliking it is reason enough.

The feature lifecycle policy in SEP-2596, a Process SEP created 2026-04-17, answers this. A feature of the core specification MAY be proposed for deprecation when at least one of three conditions is true. Another feature has superseded it and covers the same use cases. Or it carries a security, privacy, or interoperability risk that cannot be mitigated in place. Or ecosystem telemetry or SDK maintainer consensus shows that adoption is negligible compared with the cost of maintaining it. One condition is enough, so she should pick the one that applies and build her case on it. SEP-2596 is Final and kept as a historical record, so the current specification and changelog hold the authoritative requirements.